**Where does the attack surface analysis put its output, and can I trust the patches enough to merge them?**

Look in the folder where you started Claude Code. The Claude Security plugin's `/claude-security:attack-surface-analysis` command writes its report to `CLAUDE-SECURITY-<timestamp>/CLAUDE-SECURITY-RESULTS.md` there. Patches aren't always produced. If the analysis wrote some, `attack-surface-patches/PATCHES.md`, located beside the report, describes them.

Don't merge on trust. Both the findings and the patches from an attack surface analysis should be treated as untested until you have checked them yourself. Read the report and `PATCHES.md`, then verify each proposed change against your project before you adopt it.